Six hundred thousand tokens of free-text answers came back from a city transit agency's rider survey. The analyst's script, written for Claude Haiku 4.5, throws away most responses at random to make the rest fit in one request, and rare complaints about particular bus routes vanish with them.

The sampling exists because Claude Haiku 4.5 has a 200K-token context window. Claude Haiku 5.5, in the same family, holds five times as much input and can write twice as much output:

| Model | Alias | Context | Max output | Status |
|---|---|---|---|---|
| Claude Haiku 5.5 | `claude-haiku-5-5` | 1M | 128K | Active |
| Claude Haiku 4.5 | `claude-haiku-4-5` | 200K | 64K | Active |

All 600K tokens fit inside the 1M window of Claude Haiku 5.5. The model ID to send to the Claude API is the alias `claude-haiku-5-5`; this model has no separate dated full ID.